Lower time to first token and smaller requests were the two benefits announced on November 2, 2026 for agent loops and long conversations on the Messages API. Developers on Claude in Microsoft Foundry, Claude Models on Google Cloud (Anthropic managed), Claude Platform on AWS, or the Claude API could get them through a beta feature that stored the conversation server-side. The feature was message threads, switched on by the `message-threads-2026-08-12` beta header.